**`WorktreeRemove` under `claude remote-control`**

Claude Code's `WorktreeRemove` hook, which cleans up worktrees created by your `WorktreeCreate` hook, also fires for sessions that `claude remote-control` starts in `worktree` mode, where each session gets its own isolated working copy. It fires when such a session ends without crashing, and when `claude remote-control` shuts down while such sessions are still running. Both cases require that Claude Code finds no changed files, no untracked files and no new commits in the worktree. Expect the hook to run without a prompt.